**The GitHub proxy in Claude Tag**

The GitHub proxy is a separate path that Claude Tag uses in an Anthropic-hosted environment. Two kinds of traffic go through it: GitHub API requests and git operations. They skip the three allow layers that Agent Proxy, the network boundary around the session sandbox, applies to the other requests it receives. Those layers are a credential's allowed websites, allowed domain entries, and the environment's network access setting.